**Requirements fit sheet: five requests compared with file checks**

A security team listed what it wanted from file checks, the Inference hooks feature that lets an organization's AI security server allow or deny member uploads on claude.ai before Anthropic stores them or Claude receives them. The feature is in beta for Claude Enterprise organizations.

| Request | Fit | Reason |
|---|---|---|
| Screen what members put into projects | Partial | Documents that a member saves are covered, as are project documents that Claude Code or Cowork on a member's computer writes while signed in with the member's account. Files such as a spreadsheet that Claude saves to a project from its code environment are covered. Project documents that Claude writes there are not included. The new version of projects isn't checked, or isn't always checked. |
| Apply one check across all Claude products | No | Claude Code, Cowork, cloud sessions (including a chat that continues as one), the Files API, Claude Tag and Claude in Chrome aren't checked, or aren't always checked. |
| Catch material arriving from connected systems | No | The same caveat applies to text synced from a source such as Google Drive, files that Claude fetches or sends through a connector or moves from a linked computer, files from Slack, Microsoft Teams, Discord or email, and meeting content. |
| Behave the same under zero data retention or customer-managed keys | Yes | Neither changes how file checks work. |
| Stop a determined member | No | File checks aren't a hard boundary, and a member who sets out to get around them can do so. |

Eligibility has to be confirmed first: some organizations, such as those on a HIPAA-ready Enterprise plan, can't use file checks.